Setting up her first request against the auto claims eval in the Claude Cookbooks, a backend developer needs the instructions, the tool list, and a way to tell when the assistant has finished.

The `desk_agent` package supplies each piece. `system_prompt(*, no_commentary=False)` returns the system prompt, and appends the `NO_COMMENTARY` text when asked. `tool_specs(*, big_pages=False)` returns eight tools ready to pass as `tools`: five lookups and three recorders, the tools through which the assistant submits an answer.

```python
system = system_prompt(no_commentary=True)
tools = tool_specs()
recorder = RECORDERS[item["type"]]
is_terminal(recorder)  # true
```

`RECORDERS` maps a task's type to the recorder it calls for. To detect the end of a task, she checks each tool call's name with `is_terminal(name)`, which is true for the recorders.